**Doesn't the regulatory-legal plugin expect every compliance gap to get fixed eventually?**

No. The gap-surfacer skill in Anthropic's regulatory-legal plugin recognizes that sometimes the answer is "we're not going to fix this," and it treats that as a valid decision. Its condition is that the decision should be documented. You do that by risk-accepting the gap with `/regulatory-legal:gaps --accept`, giving a rationale and the name of someone with authority who accepted it. The skill's template rationale has two parts:

```
Rationale: "Requirement applies only to [condition we don't meet]. Revisit if [trigger]."
```

The first sentence states why the requirement doesn't apply, by naming a condition the company does not meet. The second names a trigger for revisiting the decision.